**Q: Where should my Zoom App's client ID and secret live while I'm developing, and what do I call the variables?**

Put them in a `.env` file loaded with `dotenv`, as the Debugging Guide in the Zoom plugin's `zoom-apps-sdk` skill (Anthropic's knowledge-work-plugins repository) does. It uses five variables, shown here with sample values. The redirect URI is your ngrok tunnel URL plus `/auth`.

```bash
# .env (never commit this file)
ZOOM_APP_CLIENT_ID=abc123
ZOOM_APP_CLIENT_SECRET=xyz789
ZOOM_APP_REDIRECT_URI=https://xxxxx.ngrok.io/auth
SESSION_SECRET=random-secret-string-here
ZOOM_HOST=https://zoom.us
```

Load the file in your server code:

```javascript
// server.js
require('dotenv').config();
// process.env.ZOOM_APP_CLIENT_ID is now available
```

The `.env` file must never be committed, so add both of these lines to `.gitignore`:

```
.env
.env.local
```